`/v1/tunnels` on the Claude API became the home of the management API for MCP tunnels, a research preview, on June 22, 2026. It took over from `/v1/organizations/tunnels` on the Admin API. The new surface used the `workspace:manage_tunnels` WIF scope and this header:

```
anthropic-beta: mcp-tunnels-2026-06-22
```

The earlier Admin API surface remained available during a migration window.